A developer of a recipe-planning agent tests client scripts and restarts containers from the same shell. That shell has an API key and a base URL exported for the scripts.

On a Docker Compose stack for self-hosted Claude Managed Agents, those exports leak into the server. Compose passes their values along, and the server uses them for model calls. Before running Compose commands, such as when turning on the Files API (in preview), clear them in that terminal:

```bash
unset ANTHROPIC_BASE_URL ANTHROPIC_API_KEY ANTHROPIC_AUTH_TOKEN
```

Two further settings depend on the stack. If it uses extra Compose files, list every one in `COMPOSE_FILE`, including `docker-compose.yml` and any `docker-compose.override.yml`:

```bash
export COMPOSE_FILE=docker-compose.yml:docker-compose.egress.yml
```

If the stack has a custom project name, export it as `COMPOSE_PROJECT_NAME`. The developer now keeps one terminal prepared this way for Compose work.